**Decision guide: is "What happens when you talk to AI?" the right tutorial for you?**

"What happens when you talk to AI?" is a video tutorial on Claude Academy that runs 5 minutes. Its address is https://academy.claude.com/tutorials/what-happens-when-you-talk-to-ai. The cases below match common needs to what the video covers.

*You wonder what goes on after you press send.* The video fits. It starts from the moment after a person sends a message, when the AI appears to be "thinking," and walks through what is actually going on under the hood.

*You have heard that AI "predicts" its answers and want to know what that means.* This is the central subject. AI models like Claude work by prediction, and the tutorial breaks down the prediction process that stands behind every AI output.

*You use Claude and want to read its answers with better judgment.* The video addresses this as well. Along with the explanation of prediction, it covers how to better interpret the responses that come back from an AI.

*A colleague who has just started using Claude asks for a short introduction to how it produces replies.* At five minutes, the tutorial is a small request on that person's time, and it takes up both the process that generates a response and the question of how to interpret one.

*You finish the video and want to continue.* The tutorial's page on Claude Academy offers a "Learn more" link titled "How AI works."